**Connecting a Bedrock agent to MCP servers through gateways**

Each MCP server of a Managed Agents agent on Amazon Bedrock points at its own gateway, so two servers of one agent do not share a gateway ARN. A server also carries a unique name of 1 to 255 characters, by which `mcp_toolset` configurations refer to it. The Anthropic Terraform provider holds these as the optional `gateway_arn` and `name` fields of `aws_agentcore_gateway`, required in each `mcp_servers` entry of `anthropic_beta_bedrock_agent`.

```terraform
mcp_servers = [
  { aws_agentcore_gateway = { name = "first", gateway_arn = var.first_gateway_arn } },
  { aws_agentcore_gateway = { name = "second", gateway_arn = var.second_gateway_arn } },
]
```